**Troubleshooting guide: reading the outcome of a `bump-plugin-shas` run**

The `bump-plugin-shas` GitHub Action (anthropics/claude-plugins-community) refreshes the pinned SHAs of external marketplace plugins. Its `freeze-shas` input holds named pins in place, and its `tracking-config` input names a JSON file whose `releases-only` entries follow GitHub releases instead of HEAD. Problems with these features surface in different ways.

**The whole run fails.** A `tracking-config` path that is set but missing or malformed fails the run. The path resolves from `$GITHUB_WORKSPACE`, and the file, such as `.github/bump-tracking.json`, must be committed in the caller repository in the form `{"releases-only": ["name", ...]}`. Add the file and the input in the same PR. Leaving the input empty, the default, makes every entry track HEAD.

**A `::warning` mentions a frozen name.** The name in `freeze-shas` matches no pinned entry or falls outside `[a-z0-9-]{2,64}`. The pin is not protected in this case, and the warning exists so that a mistyped freeze cannot fail silently.

**One entry is skipped loudly with an HTTP status.** The release lookup for a `releases-only` entry failed for a reason such as a rate limit or a transport error.

**A pin is held quietly.** An HTTP 404 means no published release, and the entry is recorded in the `skipped` output. A private or renamed upstream returns a masked 404 that looks identical, so it is held quietly too.

**A release exists but the pin stays.** Bumps are forward-only, so a "latest" release that is not ahead of the pin (a chronological back-patch, or a deleted release) is refused. The name may also be in `freeze-shas`, which takes precedence and keeps it frozen, whereas `releases-only` alone bumps once the developer cuts a release.